Two concerns occupy a product lead at an insurance software firm: answers that sound confident but are made up, and the difficulty of assembling a long, many-part prompt for a real business task. He asks which part of a prompting course deals with them.

Both fall under the Advanced level of Anthropic's Prompt Engineering Interactive Tutorial, a course in the anthropics/courses GitHub repository. That level has two numbered chapters. Chapter 8 is Avoiding Hallucinations, a hallucination being an invented answer of the kind he worries about. Chapter 9 is Building Complex Prompts (Industry Use Cases).

These are the last two of the tutorial's 9 chapters, and each consists of a lesson and a set of exercises. Since the course is intended to be worked through in chapter order, he reaches them after the Beginner level (Chapters 1 to 3) and the Intermediate level (Chapters 4 to 7).